**How notifications and the custom status line share space in Claude Code**

A custom status line in Claude Code is a bar at the bottom of the interface that displays the output of a script you configure. It is not always alone on its row. Where Claude Code puts its own notifications depends on the rendering mode. In fullscreen rendering, notifications receive a separate row. In every other case, they occupy the same row as the status line.

On that shared row, the right side belongs to Claude Code. System notifications, such as messages about auto-updates, display there. Transient notifications pass through the same area, and the context-low warning is one of them.

Turning on verbose mode places a token counter in this right-hand area too. The counter reports the size of your context as the most recent API response stated it. It is a different number from the per-turn count that appears beside the spinner, so the two should not be read as the same measurement.

Two situations put a notification under the status line instead of next to it. The first applies to people who are able to run the `/notifications` command: for them, new notifications appear below the status line. The second is a matter of width. When a notification is too wide to fit beside the text your script printed, Claude Code moves that notification down to a row below.